# Decision guide: alternatives to Roots, Sampling and Logging in a new MCP implementation

SEP-2577 deprecated three Model Context Protocol (MCP) features together in specification revision `2026-07-28`: Roots, Sampling and Logging. All three share one earliest removal, which is the first specification revision released on or after 2027-07-28. They are still in the specification, but a Deprecated feature is scheduled for removal, and new implementations SHOULD NOT adopt it. For each of the three, the specification names a migration path to build on instead.

**The server has to be told which directories or files to work with.** Roots is the Deprecated option. Three alternatives exist:

- Pass the directories or files through tool parameters.
- Pass them as resource URIs.
- Set them in the server's configuration.

**The implementation needs a large language model (LLM).** Sampling is the Deprecated option. Integrate directly with an LLM provider's API.

**The implementation needs logs or observability.** The MCP Logging feature is the Deprecated option, and its migration path has two parts:

- For stdio transports, write logs to `stderr`.
- For observability, use OpenTelemetry.

| Deprecated feature | What to use |
| - | - |
| Roots | Tool parameters, resource URIs, or server configuration |
| Sampling | Direct integration with LLM provider APIs |
| Logging | `stderr` on stdio transports; OpenTelemetry for observability |

**The implementation already exists.** An existing client or server that uses Roots, Sampling or Logging follows the same paths. It SHOULD finish migrating before the earliest removal of these features, so the work should be complete before a revision is released on or after 2027-07-28.